`GitHub authentication required. Please reconnect your GitHub account.` is the git error a session's clone produces on a Claude Code self-hosted runner that uses the Anthropic git proxy (`--use-anthropic-git-proxy`). It means the person who created the session has no working GitHub connection on claude.ai. That creator has to connect or reconnect GitHub in their claude.ai settings. Self-hosted environments are currently a public beta on Team and Enterprise plans.